Five strings can describe a member's new organization role in a Claude API role update: `"user"`, `"managed"`, `"developer"`, `"claude_code_user"` and `"billing"`. The type of the organization determines which of them a request may actually use. The chosen string is sent in the JSON body of the beta Update User endpoint, `POST /v1/organizations/users/{user_id}`, under its single body parameter, `role`.